**Code review: estimating context size after compaction (beta Messages API, Python)**

The submitted helper reads a parsed JSON response from the beta Messages API (`POST /v1/messages`) and picks the entry used to size the context window:

```python
def context_entry(response):
    return response["usage"]["iterations"][-1]
```

**Problem 1: the last entry can be a `compaction` entry.** Compaction is the server-side request that summarizes the context being closed, and its entry reports what that operation itself used. It does not report how large the closed context was. A compaction that closes a context of about 200k tokens can show only a few thousand tokens, so this helper could report a tiny context. The context window size should never be derived from a `compaction` entry, even when it comes last. Use the last `message` entry, which represents a model sampling iteration such as a turn of a server-side tool use loop.

**Problem 2: `iterations` can be null.**

```python
def context_entry(response):
    iterations = response["usage"].get("iterations") or []
    messages = [e for e in iterations if e["type"] == "message"]
    return messages[-1] if messages else None
```

**Note on what a compaction entry implies.** The default trigger is an input-token trigger of 150,000 tokens unless configured otherwise. While an input-token trigger is in effect, every `compaction` entry closes a context that had reached at least the threshold. Treat the threshold as a lower bound, because the final iteration's output and tool results can push the context past it.

**Note on totals.** The top-level `usage` fields leave out the tokens of `compaction` entries. Code that needs compaction usage has to read it from those entries.